**When summaries take up to a minute each**

Up to a minute may pass before the Claude API returns a summary of a long, token-heavy legal document. Across a big document collection, waits of that length add up if each request goes out only after the previous one finishes. The remedy is to parallelize: send API calls concurrently so that the whole collection completes in reasonable time. To learn how many calls can run at once, check Anthropic's rate limits.